**How to run a hillclimbing round on an AI agent**

Hillclimbing, as Anthropic's forward deployed engineering (FDE) playbook defines it, is the iterative refinement of agent instructions to improve task performance on a benchmark until the agent meets its acceptance criteria.

**Before starting.** Freeze a version of the eval set and climb against that version, saving new cases for the next one. A team may also set a budget and a stop rule, since every round runs all cases plus the graders, and long agent runs add up in cost.

**A typical iteration.**

1. Run the full set, ideally with several trials per case.
2. Read the traces. Subject matter experts (SMEs) examine the output and the full transcript of tool calls, reasoning and intermediate results.
3. Cluster the failures. Claude Code parses large numbers of agent trajectories and SME feedback into failure modes, such as choosing the wrong tool or stopping before verifying the output. Anthropic's engineers typically address the most common mode first, not the most recent case. Clustering before patching keeps the agent tuned to the end-to-end workflow instead of individual cases.
4. Patch the primitives, meaning the system prompt, tools or skills. Rerun the full set to confirm the improvement and that nothing regressed.

**Between rounds.** The engineers report that they often fix ground-truth labels as well as the agent. When a wrong case is corrected or removed, account for it before comparing two runs, so that a score change reflects the agent and not the eval set. Ship versioned releases to record which version produced which result. For quick checks outside the loop, a smaller subset of cases can be used, with full runs kept for changes worth confirming.